The trial run of an AI code review service is finished. A few named testers linked their organizations, and the founder now wants any eligible customer to be able to link and be billed for the Claude requests the service makes for them. Anthropic invoices the company for API usage, and it doesn't purchase prepaid credits.

The service's app uses Linked billing, which belongs to the Claude Platform OAuth beta. With invoiced billing, publishing takes two clicks in the Claude Console, made by someone with the Admin role:

1. Click **Publish app**.
2. In the dialog box that opens, click **Publish app** again.

Client authentication has to be set up for the app beforehand. No domain proof is involved and Anthropic doesn't review the app, so it is live straight after the second click.